While vetting plugins for her design agency, Faith Torres opened one in Claude Code's `/plugin` details pane and expected a list of components under **Will install**. She found a single sentence instead and wondered whether something had broken.

Nothing had broken. The **Will install** section normally lists a plugin's commands, agents, skills, hooks, and MCP and LSP servers. When Anthropic has no published component data for a plugin, the section falls back to what the marketplace entry declares, or to one of two notes. A plugin stored inside the marketplace shows `Components will be discovered at installation`. A plugin fetched from elsewhere shows `Component summary not available for remote plugin`.

Either note means the pane can't list the contents, so Faith should clone the plugin's repository and run `claude --plugin-dir <plugin directory> plugin details <plugin name>` in her shell, or read the files directly.